A release engineer has been pulling tool names out of an MCP server listing with a fragile chain of text filters over output meant for reading. The MCP Inspector CLI has a machine-readable mode that replaces the workaround. Its default, `--format text`, pretty-prints results for humans. Switching to `--format json` makes the run emit one JSON object on stdout with no banners, so the entire output can go straight into a pipe:

```bash
mcp-inspector --cli <server> --method tools/list --format json | jq '.result.tools[].name'
```

`<server>` is whichever target the engineer uses, for example `node build/index.js` for a stdio server or `--config ./mcp.json --server myserver` for one named in a file. The `jq` filter reads each tool's name from under `result.tools`.